"Nevermind," a user writes while a Claude Managed Agents agent is still working and two earlier messages wait in line. Forwarding that word as one more message would put it behind the others. The client needs an event that skips ahead of pending user messages and drives the session to `idle`, which is `user.interrupt`. In TypeScript:

```ts
await client.beta.sessions.events.send(sessionId, {
  events: [{ type: 'user.interrupt' }],
});
```

Expect nothing from it if the session has already paused at its spending budget. There the platform takes the event, disregards it and keeps no record of it.